# The preflight step in the code-modernization plugin

The code-modernization plugin for Claude Code, published in the anthropics/claude-plugins-official repository, includes a command called `modernize-preflight` that is meant to run first. Its job has three parts: check the environment, record where the code lives, and tell the user what to fix before any other modernization command runs. The arguments are:

```
<system> [target-stack] [--source <path>]
```

A value in the target-stack position that starts with `--` is read as a flag, not as the name of a stack.

The command gives its own reason for existing. Modernization runs that skip it fail late and confusingly. Without analysis tools, metrics degrade silently. Without a build toolchain, tests cannot run. When half the source is missing from the tree, dependency maps come out wrong. For this reason the command instructs Claude to run every check even after an early one fails, so that the user receives one complete readiness report instead of the first error.

The code under examination sits at `legacy/$system`, where `$system` is the first argument. That path holds either a copy of the code or a symlink to its real location, and the symlink is how a large repository stays where it is. The plugin never copies anything for the user, and Claude is told never to modify anything under `legacy/$system`.

Check 1 establishes what kind of system this is. Claude is told to fingerprint `legacy/$system` from file extensions and manifests, identifying the languages, the build system, and the deployment and config descriptors, and then to report what it found along with a rough split of the files.